Seeing which subsidiary filings come due over the next 30, 60 or 90 days is one task that Anthropic's corporate-legal plugin handles. The plugin starts from the entity list gathered in its cold-start interview, uses that list to set up a compliance calendar, and brings forward deadlines for annual reports and registered agents. The command that does this is `/corporate-legal:entity-compliance`.